**Q: Which Claude API endpoints accept a Linked billing customer's token?**

A short list. In the Claude Platform OAuth beta, a linked customer's OAuth access token works only on:

- `/v1/messages`
- `/v1/chat/completions`
- `/v1/messages/count_tokens`
- the Models endpoints

Any other request goes out as your operator service account, and so does every request that you pay for yourself. Watch for billable code execution in particular: it can't bill a customer, so requests that use it belong in the group you send as your operator service account. An app that uses per-customer tokens therefore still needs the service account for any traffic outside that list.